**Key set is on the identity provider. Done with keys?**

*Also, wouldn't Use JWKS URL be less work than pasting?*

You're halfway. Keycloak needs the key set of a self-hosted Claude Managed Agents deployment in two places:

1. **The identity provider.** This is a **JWT Authorization Grant** provider with the deployment's issuer URL. Turn **Use JWKS URL** off, and paste the set into **Validating public key**.
2. **The deployment's client.** On its **Keys** tab, import the same set as a **JSON Web Key Set**.

So the setup calls for pasting, with the URL option off. When the deployment gets a new key set, replace both copies at once and click **Save** on the client's **Settings** tab. Otherwise a removed key can keep working.